Features shipped 5x faster, complex customer issues resolved in minutes instead of days, and financial analysts running sophisticated models that used to need teams of quantitative experts: these are three changes an enterprise could see within six months. The engineering gain would come from AI pair programmers that understand the whole codebase, and the customer service gain from AI agents. This is the vision, rather than a reported outcome, offered in Anthropic's Enterprise AI Transformation Guide.